**Test plan: Python assertions for a recorded Messages API tool loop**

Code that calls the Claude Messages API without an SDK builds its own JSON, so the bodies are what to inspect, and the same goes for debugging what an application sends. The checks below are plain Python over parsed JSON. They target Anthropic's `get_weather` example on `claude-opus-5-6`: `resp1` is the first response, `req2` the follow-up request, and `resp2` the final response.

```python
thinking, call = resp1["content"]
assert thinking["type"] == "thinking" and call["type"] == "tool_use"
assert resp1["stop_reason"] == "tool_use"

assert req2["messages"][1]["content"] == [thinking, call]

result = req2["messages"][2]["content"][0]
assert result["tool_use_id"] == call["id"]
assert result["tool_use_id"] != resp1["id"]

assert [b["type"] for b in resp2["content"]] == ["text"]
assert resp2["stop_reason"] == "end_turn"
```

The first and last groups describe this example's responses: thinking plus a tool call at first, then only the text answer.

The second check guards the thinking block. Its `thinking` text is `""`, but the block remains required during tool use. The example sends it back untouched, with `signature` `EosnCkYICxIMMb3L`, in front of the call.

The third group catches a mix-up of IDs. `tool_use_id` must equal the `id` of the `tool_use` block (`toolu_01T1x1fJ34qAmk2tNTrN7Up6`), never the message's `id` (`msg_014p7gG3wDgGV9EUtLvnow3U`).

The `stop_reason` checks mirror the loop's control flow: `"tool_use"` calls for one more request, and `"end_turn"` finishes the loop. Production code should expect other stop reasons too, since these two are not the full set.